**Microsoft page says "You cannot access this right now" during Claude Desktop sign-in**

*Q: A user signing in to Claude for Government from Claude Desktop hits a Microsoft page titled "You cannot access this right now". Oddly, it works in another browser. Which portal setting do I flip to fix it?*

A: There isn't one. Microsoft Entra ID shows that page when one of your agency's Conditional Access policies blocks the sign-in, such as a policy limiting which browsers, devices, or locations may sign in. The page sometimes appears in one browser but not another. Because the refusal happens before the sign-in reaches Claude for Government, nothing in Claude Desktop or the Claude for Government portal changes it. Take it to your identity team.